On her first day at a ferry-scheduling startup, a new hire is asked to work on agents that colleagues already run with sandboxes on Docker Compose. She cannot see the material they see and starts drafting a request for access.

She may not need to send it. Access to self-hosted Claude Managed Agents can already be in place for a Claude Console organization. If she belongs to one that has it, she signs in to the Claude Console at https://platform.claude.com, switches to that organization, and reloads the page she was trying to read.

The case differs for a company with no such organization, like the shipyard partner that wants a similar setup. To request access to self-hosted Claude Managed Agents, it contacts its Anthropic account team.